For reporting to management, the Claude Code Analytics API supports three common uses. Its daily metrics, including commits, pull requests and lines of code, can feed executive dashboards that show Claude Code's impact on development velocity. They provide concrete numbers for ROI justification when a company wants to defend or expand internal adoption. They can also be exported to compare Claude Code with other AI coding tools such as Copilot and Cursor. The data covers Claude API usage authenticated against the organization's Claude Console organization.